Replacing the default HTTP client is the step to take only after trying the network options that the Anthropic Java SDK already offers. If an application still needs its own OkHttp-based behavior for Claude API calls, the work touches the build file, the source tree and the client construction. The build drops `anthropic-java` in favor of `anthropic-java-core`. The source tree gains a copy of the `OkHttpClient` class from `anthropic-java-client-okhttp`, which the developer then customizes. Finally, that customized client is used to construct `AnthropicClientImpl` or `AnthropicClientAsyncImpl`.